**Substituting a secret into an agent's outbound requests**

A vault can hold a secret that gets substituted into the requests an agent sends out. You provide the secret once as `secret_value`, with 1 to 4096 characters and no control characters, and you cannot read it back: the field is write-only and no response returns it. The variable's name in `secret_name` and the host setting in `networking` are mandatory as well. In the Claude API's beta endpoint `POST /v1/vaults/{vault_id}/credentials`, this kind of credential has the `auth.type` value `"environment_variable"`.